Creating a new linked workspace in the Claude Console is the fallback for one specific outcome of an Enterprise Frontier Safeguards (EFS) setup. Suppose a workspace is already tied to a customer's user profile and you try to attach the customer's bucket to it through the Admin API. Switch to the Console if that request returns `baa_confirmation_required`.